Every step in a construction-estimating company's provisioning script has a matching rollback, and a developer is writing the undo logic for connecting a contractor's own storage and encryption key.

Two steps in Enterprise Frontier Safeguards (EFS), in beta on Claude Platform, have effects that last. The contractor's Amazon S3 or Google Cloud Storage bucket becomes tied to the estimating company's Anthropic organization at its first successful attach to a workspace. Attaching the contractor's key is permanent, and Anthropic's record of that key can't be deleted. Archiving the workspace doesn't make the record deletable, and deleting the contractor's user profile doesn't either.

The script should stop for review before either attach. During the beta, the company should also talk to its Anthropic account team before attaching a customer's bucket or registering a customer's key.